Claude Tag, Claude working in Slack channels, has a permission checker that flags or stops certain actions. An admin can approve such an action in advance by describing it in an ordinary sentence, entered under Advanced on the page for the organization, workspace or channel. These sentences are the auto mode allow rules. Because lower levels inherit them, a broad rule placed high up pre-approves actions everywhere below it, so write every one with a narrow reach.